**When does a hand-written browser loop end?**

*First agent here. Without the tool runner, how do I know when to stop calling the API, and what order do messages get appended in?*

For the beta browser toolset in Anthropic's Python and TypeScript SDKs, each turn goes like this:

1. Call `client.beta.messages.create` with the driver in `tools`.
2. Append `{"role": "assistant", "content": response.content}` to `messages`.
3. Collect the `tool_use` blocks belonging to the toolset. If there are none, break.
4. Handle the calls in order. After the first failure, answer the remaining calls without running them.
5. Append `{"role": "user", "content": results}` and repeat.

That gives one exit, a response with no toolset calls. Anthropic's example loop adds a second by capping the turns: `MAX_TURNS = 10` with `for _ in range(MAX_TURNS):` in Python.